**Q: I don't use structured outputs for responses, just `strict: true` on my tool definitions. That's a separate thing with its own data retention rules, right?**

The two share the same terms. Strict tool use on the Claude API, enabled by setting `strict: true` on tools, runs through the same grammar pipeline as structured outputs, the feature that makes Claude's response follow a JSON schema. Because of that shared pipeline, the zero data retention (ZDR) terms for structured outputs cover strict tool use as well. Your prompts and Claude's outputs are not stored. The JSON schema alone is cached, for up to 24 hours since last use. Eligibility is qualified, and restrictions apply to Covered Models.